**Q: With 60,000 frontline workers, I'd guess Advantage Solutions trained store staff on Claude first and got to the executives later. Is that how it went?**

It went the other way. Advantage Solutions sequenced its Claude training from the top. The executive leadership team trained before anyone else, and after it finished, the company ran a three-hour Claude session for the next layer of senior leaders. Anthropic's case study reports that more than 150 senior executives and leaders were trained, including the CEO.

CEO Dave Peacock gave the reason: "We chose to start at the top, because you can't ask an organization to transform if its leaders haven't done the work themselves." Chief AI Officer Bethany Miles likewise said the company "chose to invest in AI fluency starting from the top of the organization."